Logic that belongs around every HTTP request from an Anthropic PHP SDK client can be written as a plain callable or as an object. The callable receives the request and `$next`, the closure that runs the rest of the chain. The object comes from a class that implements `Anthropic\Middleware` and exposes the identical signature as `handle()`. Either form is called a middleware, and both are accepted by the `middleware` request option.

```php
use Anthropic\Middleware;
use Psr\Http\Message\RequestInterface;
use Psr\Http\Message\ResponseInterface;

final class PassThrough implements Middleware
{
    public function handle(RequestInterface $request, \Closure $next): ResponseInterface
    {
        return $next($request);
    }
}

$client = new Client(requestOptions: ['middleware' => [new PassThrough()]]);
```